Warnings tied to browser extensions or ad blockers may appear while a developer debugs a Zoom Cobrowse integration, but they should not be taken as the root cause until API/session checks fail. This advice comes from `RUNBOOK.md`, the Cobrowse preflight runbook in the `cobrowse-sdk` skill of the partner-built Zoom plugin in the anthropics/knowledge-work-plugins repository.